**The five RTMS streams and how a bot asks for them**

Five streams are available to the bot in the Zoom plugin's Real-Time Media Streams (RTMS) example (anthropics/knowledge-work-plugins), named `audio`, `video`, `transcription`, `share` and `chat`. The bot asks for every one of them in a single request. That request is the object `{ type: 'subscribe', streams: ['audio', 'video', 'transcription', 'share', 'chat'] }`, serialized as JSON and sent on the media WebSocket rather than the signaling one. The function responsible is `subscribeToStreams`.